**Traffic that bypasses the Foundry gateway**

After `inferenceFoundryBaseUrl` is set, the Claude and Code tabs of Claude Desktop on 3P use the organization's gateway, yet some calls may still go straight to the Microsoft Foundry resource endpoint. One client doesn't honor the key yet and needs its gateway routing configured on its own, as its setup guide explains. That client is the Claude add-in for Microsoft 365.